**Two Deltas Compared: Reconciliation and Payroll in the month-end-prep Workbook**

The close packet workbook defined for month-end-prep, a skill in Anthropic's small-business plugin, has two sheets that check the ledger against an outside figure. Each has a column named Delta, but the two are computed and signaled differently.

| | Reconciliation sheet | Payroll sheet |
|---|---|---|
| Included | As a standard sheet | Only with a payroll connector connected |
| Ledger side | Deposit date and amount | The month's payroll expense lines, matched by date |
| Outside side | Processor name, arrival date and net payout | Payroll connector totals |
| Delta | Ledger amount minus processor amount | Ledger minus (net pay + employer taxes) |
| Signal | Color-coded Status column | Flag when Delta is above 0.50 |

On the Reconciliation sheet, the processor is PayPal, Shopify, Square or Stripe, and its settlements sit side by side with ledger deposits. Status takes one of five values. RECONCILED gets a green fill. DATE_MISMATCH and UNRECONCILED_IN_LEDGER get yellow, while MISSING_IN_LEDGER and UNMATCHED_DEPOSIT get red.

The Payroll sheet is organized by run: each payroll run has a row, and a contractor row and a total row complete the sheet. Four connector fields fill its pay and tax columns:

```
totals.gross_pay
totals.employer_taxes
totals.employee_taxes
totals.net_pay
```

For the contractor row, the Net pay column uses `total.wages` instead. Gross pay and employee taxes are displayed on the sheet, but only net pay and employer taxes are subtracted from the ledger amount when the payroll Delta is calculated.